To get a business process documented with Anthropic's Operations plugin (repository anthropics/knowledge-work-plugins), a user supplies either the name of the process or a description of it as the argument to a slash command. The argument hint reads `<process name or description>`, and the command belongs to the process-doc skill, which is invoked like this:

```
/process-doc $ARGUMENTS
```